**Q: Flags for /entity-compliance?**

The `/entity-compliance` command in Anthropic's corporate-legal plugin (repository anthropics/claude-for-legal) lists its options in this argument hint:

```
[--init | --report [--days N] | --update [--from-report] | --sweep | --audit | --export [--format csv|table]]
```

That gives six top-level flags: `--init`, `--report`, `--update`, `--sweep`, `--audit` and `--export`. Three of them take an optional modifier. `--report` can be followed by `--days N`, `--update` can be followed by `--from-report`, and `--export` can be followed by `--format` with either `csv` or `table`. The other three, `--init`, `--sweep` and `--audit`, show no modifier in the hint. Each top-level flag sends the skill to a different mode of working with the entity compliance tracker.